A developer at a property-management firm is building an admin dashboard with a button that clears Claude's data from a building's Slack channel. The dashboard should show a confirmation naming the channel, and she has been echoing back the ID from the form without reading the reply.

The Remove Slack Channel endpoint of the Claude Tag API (beta, Claude Enterprise organizations only) returns a response that confirms the removal:

```json
{
  "type": "slack_channel_deleted",
  "slack_channel_id": "slch_011CZkZmRt4vNq8sHbYw2KdX",
  "id": "slch_011CZkZmRt4vNq8sHbYw2KdX"
}
```

The `type` is `slack_channel_deleted`, and both `slack_channel_id` and `id` hold the channel's `slch_` ID, so either field can fill the confirmation message. Her wording should allow for timing: the channel's settings and Bundle attachments are gone at once, while the rest of the data is deleted in the background.